Where the commerce-agents merchant agent (GitHub repository anthropics/commerce-agents) is deployed decides which analysis method is available. Querying with SQL works on every deployment. An Agent SDK build meets the analysis contract with a subagent limited to exactly the read tools, which `build_analysis_agent` in `merchant_agent_sdk/agent.py` creates. The hosted sandbox is narrower: it runs only on the Anthropic API, counting a Foundry deployment hosted on Anthropic. The option that mounts that sandbox is `analysis_use_code_execution`.